A finance manager inherits a spreadsheet from a colleague who has left. Assumptions are typed inside formulas, the tabs look different from one another, and nobody knows which copy is current. He wants a list of rules for building the next one.

The `creating-financial-models` skill, a custom skill for Claude in Anthropic's claude-cookbooks repository, sets out five modeling standards among the best practices it applies:

- Consistent formatting and structure
- Clear documentation of assumptions
- Separation of inputs, calculations and outputs
- Error checking and validation
- Version control and change tracking

Several of these match his complaints directly. Separating inputs from calculations and documenting assumptions deal with the numbers hidden in formulas. Consistent formatting and structure deals with the mismatched tabs. Version control with change tracking deals with the question of which copy is current.